# Claude Code FAQ: commands added in late February 2026

**How do I copy one code block out of a response?**
Use `/copy`, which Claude Code added in version 2.1.59 (February 26, 2026). When code blocks are present, it shows an interactive picker where you select an individual block or the full response.

**Can I skip that picker?**
Yes. Version 2.1.63 (February 28, 2026) added an "Always copy full response" option to the picker. After you select it, later `/copy` commands bypass the code block picker and copy the whole response directly.

**Why does Claude have context I didn't repeat?**
Starting with 2.1.59, Claude automatically saved useful context to auto-memory. The `/memory` command manages it.

**Does each git worktree have its own auto memory?**
Not from 2.1.63 onward. A git worktree is an extra working directory of a repository, and that release made project configs and auto memory shared across worktrees of the same repository.

**Do I have to write `/simplify` and `/batch` myself?**
No. Both are bundled slash commands that came with Claude Code in version 2.1.63.

**When did Remote Control become a CLI subcommand?**
Version 2.1.51 (February 24, 2026) added `claude remote-control` for external builds, which enabled local environment serving for all users. One day later, version 2.1.58 (February 25, 2026) expanded Remote Control to more users.

**How do I know whether my installation is new enough?**
Run `claude --version` and compare the result with the version numbers above.